Mei has just joined a community choir and expects to share costs with several new people. Before adding a money plugin to Claude, she wants to see what it offers for keeping track of people and checking on her account, apart from making payments.

The Versine plugin on the Claude marketplace has four contact tools: `add_contact`, `find_contact`, `list_contacts` and `update_contact`. Its listing says that Claude can find a contact and then draft a payment or a request.

Among Versine's other tools are these seven:

```
get_balance
get_gifts
get_permissions
get_status
list_activity
list_my_actions
submit_feedback
```

According to the listing, Claude can check the user's balance and recent activity, and the user chooses what Claude may do through fine-grained permissions in the Versine app settings. Mei sets those permissions there.